**Ranking the three ways to sign in to Claude in Amazon Bedrock**

*Is there an order of preference, or are they all equivalent?*

They aren't equivalent. Claude in Amazon Bedrock, the Messages API on the `bedrock-mantle` endpoint, supports three authentication paths, and you pick one by your security requirements.

The recommended path is a Bedrock service role, which uses AWS-managed keys and gives the most secure long-lived access. IAM assumed roles suit identity federation, with sessions of 12 hours at most. Bearer tokens, which AWS calls Amazon Bedrock API keys, come last: AWS recommends signing requests with temporary AWS credentials whenever possible, so a token is the least preferred path and is meant for software that can't sign requests.